Before Claude can run Python in a Jupyter notebook from a Claude Code CLI session connected to VS Code, three pieces have to be in place. The Jupyter extension `ms-toolsai.jupyter` is needed, a notebook must be active, and there must be a Python kernel. These are the prerequisites of `mcp__ide__executeCode`, the code-running tool on the `ide` MCP server that the Claude Code VS Code extension provides.